Mail from "boss@company.com" with "urgent" or "asap" in its lowercased subject gets special handling in an example listener of the TypeScript email-agent demo (anthropics/claude-agent-sdk-demos). A listener is a script that runs on an event, and this one's handler ignores every email that fails either check. For the rest it makes two calls:

```typescript
await context.notify(`Urgent from boss: ${email.subject}`, {
  priority: "high"
});
await context.starEmail(email.messageId);
```

The config behind this behavior sets `enabled: true` and `event: "email_received"`, with the name "Boss Urgent Watcher" and the ID `boss_urgent`.